**Claude as a research partner for gene expression studies**

Genomic analysis in the Claude apps rests on a division of labor. The researcher brings domain expertise: knowledge of the tissue, the experimental design and the biological question. Claude takes on the computational bioinformatics and the literature synthesis. It analyzes gene expression data to find patterns and helps turn those patterns into testable hypotheses about biological mechanisms.

A session begins when the researcher shares genomic data and describes what they want to explore. From there, Claude can do three kinds of work. It can analyze differential expression, meaning the differences in gene expression between conditions such as adult and pediatric samples. It can create visualizations. It can also search scientific databases to place the findings in context.

With differential expression datasets in hand, Claude examines the data and runs pathway enrichment analysis, which asks which pathways or sets of genes are enriched in each condition. It represents expression patterns visually, for example as a heatmap, and it names the key biological processes that stand out in each group. In an adult-versus-pediatric liver comparison, Claude reported developmental programs and tissue remodeling on the pediatric side and mature metabolic specialization, such as CYP450 drug metabolism, on the adult side.

The analysis can continue in the same conversation. A researcher who wants to know which results are new can ask Claude to search PubMed as a follow-up. Claude separates the findings that the literature already documents well from those that appear to be novel discoveries, which helps the researcher pick the most promising avenues for further research.